Getting partners aligned quickly with a company's brand standards is the benefit that Opendoor's Chief Marketing Officer, David Corns, named first, alongside sharper insights, faster briefs and stronger ideas. Corns, who called the Opendoor brand the company's most valuable asset, was describing what Opendoor can do with brand.ai. That tool is a brand management platform powered by Claude and covered in an Anthropic customer case study.